# Worked example: a quieter personal setup for Claude Code

Priya finds her Claude Code terminal too busy and writes down what she wants changed. She plans to put her choices in her user settings file, `~/.claude/settings.json`, and matches each wish to a key.

She begins with the display. The spinner, shimmer and flash animations distract her, so she picks `prefersReducedMotion`, which reduces them or turns them off. The grayed-out prompt suggestions in the input box can be hidden with `promptSuggestionEnabled`. For the `@` file picker, `respectGitignore` keeps gitignored files out of the list. She often runs shell commands with the `!` prefix and wants no reply afterward, which `respondToBashCommands` handles by stopping Claude from responding.

Next come the times she steps away. `preferredNotifChannel` lets her choose between a terminal bell and a desktop notification when a task completes, and `remoteControlAtStartup` connects Remote Control automatically as each session starts.

Two keys concern the conversation's context. She can choose the prompt cache lifetime for the main conversation with `promptCacheTtl`. With `precomputeCompactionEnabled`, she can stop Claude Code from writing the compaction summary in the background before her context fills up.

All eight of these keys are valid in any settings file, so her user file works, and a project, local or managed file would have worked too.

Her last wish breaks the pattern. To remove the PR review status badge from the prompt footer, and to stop the pull request check that feeds it, she needs `prStatusFooterEnabled`. Claude Code keeps that key in its global config, so she edits `~/.claude.json` for this one change.